Code that must keep pointing at the same Claude Enterprise custom role over time should not key on the role's name. For roles provisioned by Anthropic, the name returned by the Admin API might be changed by Anthropic, and it may not match the label an administrator sees in claude.ai. Save the identifier instead, a value such as `rbac_role_01CdEfGhIjKlMnOpQrStUv` found in the `id` field, and read `display_name` when the role's name is needed.